Use cache diagnostics on the Claude API to locate the point at which a request's prefix diverged. It fits into a two-step routine after any cache-invalidating change, such as a new tool definition or a different `effort` setting. Step one is to confirm that prompt cache reads have not dropped. Step two, needed only if they have, is to consult cache diagnostics. The location matters because the cache is a byte-exact prefix match, and everything after a difference is invalidated.